A second-hand marketplace asks Claude to mark each listing photo description as "furniture", "clothing" or "electronics". Since the answer is a single word, the developer allowed just 5 tokens of output. Many calls now return with no category.

The cause is thinking, the reasoning a model does before it answers. Thinking tokens count toward `max_tokens`, the Claude API cap on one response, and many Claude models think by default. With a cap of 5, the allowance can run out before any text is written.

The developer should raise `max_tokens` enough to hold the thinking as well as the word. The extra room is not charged, because billing follows tokens generated. To keep the classifier cheap, the setting to lower is effort, which controls how much the model thinks and usually generates fewer tokens when reduced.